The Trainual plugin's listing on the Claude marketplace says that connecting Trainual to Claude gives "answers grounded in how your company actually works." The listing names three areas that these answers cover: Training, Operations, and Performance. It also states a condition on what the plugin can reach: "Access follows your Trainual permissions."